The Admin API path `/v1/organizations/webhooks` is where you create and manage organization webhook endpoints, the URLs to which Anthropic sends events about your organization. This feature is in beta on the Claude API, under the beta header `webhooks-2026-10-07`. The Claude Console offers a second way to manage endpoints, with a limit: it covers some event types, not every one.